The check `file.Downloadable != true` guards the download step in C# code that saves the files of a Claude Managed Agents session (beta). Each `file` comes from paging through the result of `client.Beta.Files.List`. When the property has any value other than `true`, the loop moves on without calling `client.Files.Download` for that file.

```csharp
await foreach (var file in files.Paginate())
{
    if (file.Downloadable != true) continue;
    using var download = await client.Files.Download(file.ID);
}
```